**Two extra channels for a backend built on idle notifications**

Holding a stream open and listing the events of `running` sessions are the two ways that a webhook-reliant backend learns about tool calls that wait for its answer. One of them becomes necessary once a Claude Managed Agents session has `async_tools` set to `{"type": "enabled"}`. Such a session can have a call pending on the backend while other work carries on, and in that state the idle notification, the `session.status_idled` webhook, may never be sent.